**Get Slack Workspace in Python**

Get Slack Workspace reads one workspace object from the Claude Tag API, which is in beta and limited to Claude Enterprise organizations. Its input is the `slws_` ID, which a lookup by Slack's own workspace ID provides. The Python SDK returns an object whose settings can be read as attributes, such as `workspace.settings.instructions`.

```python
client = anthropic.Anthropic()

workspace = client.beta.organization.claude_tag.slack_workspaces.retrieve(
    "slws_011CZkZnWa7xPc3uJfZe5LgT"
)

print(workspace.settings.instructions)
```